Suppose two GitHub repositories mounted on one Claude Managed Agents session each contain a skill with an identical name. Neither is dropped: each is announced under its own mount path. Likewise, an organization `verify` skill attached through the Skills API can sit beside a repository `verify` skill at a separate path, leaving a model like `claude-sonnet-5-5` to choose according to what was asked. The beta, which discovers repository skills on Anthropic-hosted (`anthropic_cloud`) environments, permits these skill name collisions.